Noor's script produces four versions of each job advert through separate model calls. One morning a hiring manager opened the output and found a heading with nothing beneath it, and no sign that anything had gone wrong.

The Claude Cookbook recipe on the orchestrator-workers pattern (December 19, 2024) guards against this. Workers are the LLM calls that perform subtasks planned by an orchestrator LLM, and the recipe's Python implementation validates each worker response so that empty outputs are caught and handled:

```python
worker_content = extract_xml(worker_response, "response")
if not worker_content or not worker_content.strip():
    print(f"⚠️ Warning: Worker '{task_info['type']}' returned no content")
    worker_content = f"[Error: Worker '{task_info['type']}' failed to generate content]"
```

The helper `extract_xml` pulls the text from the `<response>` tag. When that text is missing or only whitespace, a warning is printed and a visible error message takes the place of the blank result.